An `evaluated_permission` of `allow` clears a custom tool call to proceed in Claude Managed Agents (beta). Custom tools execute inside the developer's own application, so two steps follow: the application runs the tool, and then it sends the custom tool result to the session. Take a tool named `add_ticket_note` that writes an internal note on a support ticket. On `allow`, the application adds the note and returns the note ID as the result. A call that closed before the application got to it, for example after an interrupt, is skipped.